A developer who already runs Claude Managed Agents sessions with MCP servers, subagents and advisors, workflow runs, permission policies or session budgets can use those features in a session with async tools. The same holds for defined outcomes, web fetch, scheduled deployments and OpenTelemetry spans. Teams on self-hosted sandboxes have one preparatory step, which is updating the worker. Teams that rely on session webhooks are supported too, but should not expect a webhook for every call. Managed Agents is in beta and uses the beta header `managed-agents-2026-04-01`.